**Looking up one credential's metadata in a Managed Agents vault**

To read the metadata for one specific secret held in a vault, the Anthropic-managed store used by the Claude Managed Agents beta, two identifiers are needed: the `vault_id` of the container and the `credential_id` of the secret. Placing them in `GET /v1/vaults/{vault_id}/credentials/{credential_id}` fetches that credential's metadata. The API names this operation GetCredential, and like other vault requests it requires the `anthropic-beta: managed-agents-2026-04-01` header.